**Two of our custom Skills would both be labeled "Quarterly Report" in the workspace. Will the Claude API reject the second as a duplicate?**

No. That label is the `display_name` of a custom Agent Skill, and it doesn't need to be unique within the workspace. An explicit value may be up to 255 characters.

The field is also optional when you create the Skill. Leave it out, and it derives from the `name` in the YAML frontmatter of the bundle's `SKILL.md` file. Don't confuse the two fields: the frontmatter `name` has tighter rules, with at most 64 characters and only lowercase letters, numbers and hyphens. To tell two same-labeled Skills apart, use their IDs, such as `skill_01AbCdEfGhIjKlMnOpQrStUv`.